Joining a Zoom session from a Next.js or React component only while that component is mounted, and closing it on cleanup, is handled with an `isMounted` flag and two refs. Inside `useEffect`, a `'use client'` component loads the Zoom Video SDK UI Toolkit by dynamic import, keeps the default export in `uitoolkitRef`, and skips `joinSession` if the flag is false or the container is missing. This is the React pattern in the Zoom plugin's `ui-toolkit/web` skill; two excerpts follow, with `config` holding the session settings.

```typescript
// inside init(), called from useEffect
const uitoolkitModule = await import('@zoom/videosdk-zoom-ui-toolkit');
const uitoolkit = uitoolkitModule.default;
uitoolkitRef.current = uitoolkit;

if (!isMounted || !containerRef.current) return;

uitoolkit.joinSession(containerRef.current, config);
```

```typescript
// the effect's cleanup
return () => {
  isMounted = false;
  if (uitoolkitRef.current && containerRef.current) {
    try {
      uitoolkitRef.current.closeSession(containerRef.current);
    } catch (e) {}
  }
};
```